A 6th-grade reading level is the default for case updates drafted for a law school clinic's client, someone assumed to be probably stressed and possibly new to how legal process works. The actual level follows whatever plain-language standards appear in the plugin's CLAUDE.md config. These assumptions govern `/legal-clinic:status client`, the client-facing mode of the `status` skill in the legal-clinic plugin from Anthropic's GitHub repository anthropics/claude-for-legal.